Several people in one organization can end up sharing Claude Cowork skills with the same generic title, and those titles then collide in the organization's plugins directory. "meeting-prep" is the kind of name at risk, since other meeting-prep skills may already exist there. Choosing something like "sales-customer-renewal-prep" avoids the clash. The habit to keep is naming skills and plugins specifically.